This week one startup in a growth investor's coverage crossed a $1B post-money valuation, and another priced its round lower than before. She wants both to stand out without the slide turning into a traffic light.

The funding-digest skill in the S&P Global plugin allows two semantic colors, meaning colors that signal something about the data, and asks that they be used sparingly. Muted red `C0392B` marks down rounds or negative signals, only as a small dot, a tag or a single-word highlight, and never as a fill or background. Muted green `2E7D32` marks standout positive metrics such as a new unicorn or an outsized round, with the same minimal usage: a dot, a small tag or a single highlighted number.

In a quiet week where no data point warrants an indicator, the skill says to use no color at all. A fully monochrome slide is correct.